An intake saying "three lots delivered" may not reveal whether the contract called for separate lot deliveries or one shipment split for convenience. In that case Anthropic's claude-for-legal repository calls for a `[VERIFY: ...]` question instead of a silent assumption that U.C.C. § 2-612 governs. Multi-lot breach letters cite § 2-711 and § 2-712 (cover) as remedies under this primary placeholder:

```
[CITE: U.C.C. § 2-612 — installment contracts; substantial impairment of the installment]
```

They also carry a `[SIGNER NOTE:]` block above the draft, asking the signer to confirm the delivery structure before sending. These rules belong to the litigation-legal plugin's `/demand-draft` skill.